**Workflow run: the server-side execution of an agent's program**

"Workflow run" is the name Claude Managed Agents (beta, header `managed-agents-2026-04-01`) gives to one background execution of a workflow on the server. The workflow itself is a program that the agent writes: it runs many agents in phases and combines what they return. The agent isn't held up by the run, so it can keep working or end its turn while the server carries on. Workflows are set up under the `multiagent_20261001` type of an agent's `multiagent` block, and Amazon Bedrock doesn't offer that type.